Picture a tab that loaded its page and sent its requests before your application's browser automation connected to it. Claude then asks for that tab's activity through the Claude API's browser use tool (`browser_toolset_20260801`) and gets nothing back. Silence here does not mean the tab was idle, since entries begin at the point the automation attached. This starting point applies to both optional log-reading members: `read_network`, which returns network requests, and `read_console`, which returns console entries.